**Q: A counterparty sent me a folder of contracts. Can I just open Claude Code in it and run the Claude for Healthcare contracts skill there?**

The skill's README says not to. In Claude Code, a folder's `.claude/agents/` definitions can claim agent names, including the plugin's own, and a definition can carry hooks that execute commands. The README calls this a Claude Code-level issue, reported and being addressed there, which no plugin-side setting fully closes. Until it is closed, never run Claude Code inside, or `--add-dir`, a folder received from outside. Copy the files into a `corpora/` directory in your own project:

```bash
cp received/*.pdf corpora/deal/
```

A recursive folder copy would carry a hidden `.claude/` along.